In a public repository, committing is your job when you want Claude Code to get a pull request ready. Switch to a branch that isn't the default branch, commit your change there, and only then type the command. The reason for this manual step is that no commit is made in a public repository by `/ship`.